A vendor's tool server keeps failing for a small agency's assistant, and the agency's developer can't tell whether the vendor rejected the message or was never reached.

The Claude API's OpenTelemetry MCP client spans, which record each message sent to an MCP server, answer through `error.type`. The value comes from the first case that applies:

1. The server returned a JSON-RPC error: its `code`, for example `-32602`.
2. The Messages API request failed first: the request's error type.
3. A `tools/call` request or a message about it failed: `tool_error`.
4. Connecting to the server or listing its tools failed: the Messages API uses `invalid_request_error`, or `tool_error` when it connects for a tool use. Managed Agents uses `mcp_authentication_failed_error` if authentication failed, otherwise `mcp_connection_failed_error`.

Because order matters, a tool call rejected with `-32602` reports that code, not `tool_error`.